# Design note: structured output and auto mode in Claude Code workflows

This note covers how a Claude Code dynamic workflow, a JavaScript script that spawns subagents through `agent()`, should request structured results when it runs in auto mode. Auto mode is the permission mode in which a classifier reviews actions.

## Why use a schema

A subagent returns prose by default. Adding a `schema` option to the `agent()` call makes it return JSON matching that shape:

```javascript
const found = await agent('List every .ts file under src/routes/.', {
  schema: { type: 'object', required: ['files'], properties: { files: { type: 'array', items: { type: 'string' } } } },
})
```

## Three ways a schema can stop a call

| Situation | Outcome |
| :- | :- |
| Claude Code can prove the schema contradicts itself | The call fails with an error naming the contradiction, and the subagent never starts |
| The schema exceeds 4,096 characters, excluding descriptions, in auto mode from February 16, 2027 | The call resolves to `null` |
| Output still fails validation after five attempts | The call fails with an error that includes the last validation failure |

The contradiction check happens before the subagent is started. One provable case is a `required` key that `additionalProperties: false` rules out. The attempt count in the last row can be changed by setting `MAX_STRUCTURED_OUTPUT_RETRIES`. The size limit produces `null`, whereas the other two cases produce errors.

## Script prompts carry no user authority

When the auto mode classifier reviews a workflow subagent's actions, the prompt passed to `agent()` does not count as a request from you. Claude Code marks that prompt as text the script computed. A design should therefore not assume that wording inside an `agent()` prompt is treated as the user asking for an action.